Every Friday, Gabriel, a budget owner at a retail chain, messages team leads to learn which employees are close to their Claude cap. He would prefer a single roster covering everyone.

The Claude Enterprise Admin API provides it through `GET /v1/organizations/spend_limits/effective`, called with a key that has the `read:spend_limits` scope. The API is in public beta for Enterprise plans with usage credits enabled. The response's `data` array holds one SpendSummary per current member, a row with the effective limit and period-to-date spend. Rows are ordered by join date with the newest member first, and ex-members aren't listed. A member without a per-user override shows a `source.type` of `seat_tier`, `rbac_group` or `organization`, which tells Gabriel where the limit was inherited from. The response also carries a `next_page` cursor, and Gabriel keeps requesting pages until it comes back `null`.